**Q: I get that the Zoom Probe SDK checks devices and networks, but what do people actually build with it? I'd love some concrete ideas.**

The probe-sdk skill in the partner-built Zoom plugin for Claude lists four high-level scenarios. One is a pre-join diagnostics page shown before the Meeting SDK join action. Another is a support workflow that captures a structured report for customer troubleshooting. A third is a device certification flow for kiosk or controlled endpoint environments. The last is browser capability gating for advanced media features. The skill points to `scenarios/high-level-scenarios.md` for details on these scenarios.